**Q: Am I right that the clinical-trial-protocol-skill ends differently depending on the mode I picked, but still reminds me of the disclaimers?**

That's right. The clinical-trial-protocol-skill in the anthropics/life-sciences repository defines a final output for each of its two modes. In Research Only Mode, it tells Claude to display the location of the research summary and offer to continue with the full protocol. In Full Protocol Mode, it tells Claude to congratulate the user and display the protocol's location and the next steps. The final output also includes a reminder of the skill's disclaimers, which say the protocol is preliminary and is not an official FDA or IRB determination or approval.